**We prototyped on the Claude API without touching any tier setting. Now that real users are arriving, do we have to graduate to something else?**

No switch is required. Your prototype has been running on the Standard service tier, which is the default for all Claude API requests, and Standard is intended for scaling everyday use cases as well as piloting them. Know what it promises, though: availability is best-effort, since the API prioritizes your Standard requests alongside everyone else's requests. Service tiers as a whole are a legacy feature, and Priority Tier, the tier that gets served first, is open only to organizations with an existing capacity commitment, which can no longer be bought. If best-effort availability isn't enough for your launch, Anthropic sales handles guaranteed capacity: https://claude.com/contact-sales.